A support operations manager uses Claude to sort incoming tickets into queues. Her report to leadership says the system is "fast and cheap", and leadership wants numbers.

Reference answers in the evaluation set of the July 2024 Claude Cookbook guide "Retrieval augmented generation" name key metrics for a Claude ticket classification system: 95th percentile response time and average cost per classification. The 95th percentile is the time within which 95 percent of requests finish, which differs from an average. One routing example in those reference answers reported:

- 89.01% accuracy
- a 1.61-second 95th percentile response time
- $0.0004 per request

Those figures describe that single example. The manager should measure her own system on a set of tickets, recording correctness, response time and cost for each, and then report accuracy, the 95th percentile time and the average cost per classification.